**Surely every cloud renames the model?**

*We're adding Microsoft Foundry and Google Cloud next quarter. I assumed I'd need a vendor-specific name for Claude Opus 5.5 on each.*

That assumption doesn't hold for those two. The unprefixed model ID `claude-opus-5-5` selects Claude Opus 5.5 on five platforms:

1. Claude API
2. Claude Models on Google Cloud (Google managed)
3. Claude Models on Google Cloud (Anthropic managed)
4. Microsoft Foundry
5. Claude Platform on AWS

Both Google Cloud variants share the string, whichever company manages them. Amazon Bedrock is where the name changes: it uses `anthropic.claude-opus-5-5`, and Amazon Bedrock (bedrock-runtime) uses `global.anthropic.claude-opus-5-5`. For the two clouds you're adding, the ID you already send to the Claude API carries over.